**Is there a special session parameter for self-hosted sandboxes? My Claude Managed Agents app creates sessions in one place, and I'd rather not branch on environment type.**

No branch is needed. A session targets a self-hosted environment with `environment_id=env_...`, exactly as it targets a cloud one, so your session code can treat the ID as a setting.

The extra pieces sit outside session creation. Self-hosting requires an environment key, which you generate on the environment's page in the Console and set as `ANTHROPIC_ENVIRONMENT_KEY`. It also requires a worker that you operate yourself, which polls Anthropic's work queue and runs the tools on your infrastructure. The primary path for the worker is `EnvironmentWorker.run()` in the SDK; the CLI offers `ant beta:worker poll`.